**Questions and answers: updating a memory on Google Cloud (Anthropic managed)**

*What is being updated?*
A memory is a text document at a path inside a memory store, a beta feature of the Claude API. The Update a Memory operation changes its text, its path or both.

*Which URL and credentials does Google Cloud use?*
Requests go to `claude.googleapis.com`, with the project, the `global` location and the workspace in the URL ahead of `/invoke/v1/memory_stores/...`. Authentication is a bearer token printed by `gcloud auth application-default print-access-token`. This call writes new text and asks for it back:

```bash
curl "https://claude.googleapis.com/v1/projects/$ANTHROPIC_GOOGLE_CLOUD_PROJECT/locations/global/workspaces/$ANTHROPIC_GOOGLE_CLOUD_WORKSPACE_ID/invoke/v1/memory_stores/$MEMORY_STORE_ID/memories/$MEMORY_ID?view=full" \
    -H 'Content-Type: application/json' \
    -H 'anthropic-version: 2026-10-21' \
    -H 'anthropic-beta: agent-memory-2026-07-22' \
    -H "Authorization: Bearer $(gcloud auth application-default print-access-token)" \
    -d '{"content": "Standup moved to Tuesdays."}'
```

*Why add `view=full`?*
The `view` query parameter controls whether a returned `memory` or `memory_version` carries its `content`. An update defaults to `basic`, and in that view `content` is `null`.

*Is the default the same for every memory operation?*
No. Retrieve operations default to `full`, while list, create and update operations default to `basic`.

*Does `full` have a limit?*
For list operations it does: with `full`, a page holds at most 20 items.

*Can a client tell that a memory changed while staying in the basic view?*
Yes. Both `content_sha256` and `content_size_bytes` are always set, whichever view is used, so comparing them with earlier values reveals a change without fetching the text.